**Does Managed Agents need its own error parser?**

Code that already reads Anthropic API failures will meet the same shape on the beta Claude Managed Agents endpoints. A failed call yields an HTTP status code plus JSON with three top-level fields. The first holds the word `"error"`, the second nests a category and a readable explanation, and the third identifies the request. Their names are `type`, `error` and `request_id`, and together they form the standard Anthropic API error format.

```json
{
  "type": "error",
  "error": { "type": "not_found_error", "message": "Description of what went wrong" },
  "request_id": "req_011CRv1W3XQ8XpFikNYG7RnE"
}
```